# On-call runbook: cache reads fell after a Claude API deploy

**Applies to:** services that use prompt caching on the Claude API, where cache writes rose and cache reads dropped after a release.

**Step 1. Locate the divergence.** Start with cache diagnostics, which shows where a request's prefix stopped matching the cached one. Everything after that point is being written again rather than read, so the position narrows the search.

**Step 2. Compare request settings as well as text.** A release can break the cache without altering a word of the prompt. Look for a difference in any of these:

- `effort`
- the thinking configuration
- the `speed` setting
- the system prompt
- a tool definition
- the structured outputs format, where a switch invalidates the cache for that conversation

**Step 3. If every request misses, look for changing text near the front.** A timestamp, queue position or status line placed ahead of the stable prefix differs on each call, which turns each call into a full cache write. Small size offers no protection: Anthropic tested a 25-token status line at the front of the system prompt, and each request wrote the entire conversation.

**Step 4. Fix the placement.** Move per-request text to the end of the newest user turn, after the last cache breakpoint. In the same Anthropic test, that position left the cache read intact.

**Step 5. Verify.** Confirm that cache reads have recovered. If they remain low, return to cache diagnostics with a new request and find the next point of divergence.

**Prevention.** Add a cache-read check to the release process for any change on the Step 2 list.